An undergraduate used the standalone Claude Science app for a summer project and is now on the Free plan with the same account. She wants to reopen her analyses in Claude and can't find a way to start.

Claude Science needs a Pro, Max, Ultra, Team, or Enterprise plan. It is in beta, and some Team and Enterprise organizations don't have it yet. Visiting claude.ai/science shows whether it's available to a given person.

The Free plan still leaves her one option. Because she used the app with this account, she may be able to add some of her app projects to Claude at claude.ai/move-claude-science. Adding projects doesn't unlock the feature, though: to use Claude Science itself, she needs a paid plan.